The freight-quoting team at a logistics group runs its own Claude Console organization, which sits under the group's parent organization. The team wants a record of what happens in its workspace, but the other subsidiaries worry that a change for one team will start logging for everyone.

That worry is unfounded when the team uses Enterprise Frontier Safeguards (EFS). Its Console organization is a linked organization, meaning a workload organization beneath a Claude Enterprise parent. Once it accepts the EFS and Enterprise Data Controls terms, the Compliance API switches on and begins recording that organization's activity. The parent organization is unaffected, and so are the other organizations under it.

The team should plan for one consequence before accepting: it cannot switch the Compliance API off by itself afterward. Safety Cases and Access Transparency depend on the API staying on for a Claude Console organization with EFS.